**I tried running `/ship` through `claude -p` and nothing happened except an error about the kind of session. Am I passing it wrong?**

The trouble is where you typed it. Claude Code's `/ship` (open a pull request and follow up on it) and `/steward` (follow up on one that's already open) don't start in sessions such as `claude -p`. There they print `Nothing started. Claude Code's built-in /ship doesn't start in this kind of session`, or the matching line for `/steward`. Open a terminal and run:

```bash
claude
```

Then type `/ship` or `/steward` at the Claude Code prompt.